**`pyproject.toml` already says 3.10. Can I skip the Python check?**

*I know `anthropic` Python SDK 1.x needs Python 3.10 at minimum, and our manifest is fine.*

The manifest is only one place where a 3.9 floor can sit. It may also be in CI config, `tox.ini`, `noxfile.py`, `.python-version` or a `Dockerfile`, for instance as a `3.9` CI matrix entry or a `python:3.9` base image. Search those files and the manifests for five strings: `requires-python`, `python_requires`, `python-version`, `py39` and `3.9`.

If something turns up, treat raising the floor as a decision for the project's owner and propose it as its own change instead of editing it silently. On Python 3.9, `pip` keeps resolving the last 0.x release, so an environment left there never receives 1.x.